**Our colors, type and components already live in a GitHub monorepo. What's the right way to get them into a Claude design system, and will it touch our code?**

Choose the Sync from GitHub card on the new design system's page. Claude asks which repository to read and what you want brought in, then fills in the page from the code. It's designed to leave your repository unchanged. It imports colors, type styles, spacing, corner radii, fonts, logos and docs. Components are optional, and Claude asks first because they require running your project's build. Point Claude to the folder with the interface code so it doesn't have the whole repository to read. Design systems are in beta on Pro, Max, Ultra, Team and Enterprise plans, not Free.